**`processing` in a plugin version's `content_scan`**

`processing` is the state a plugin version's `content_scan` object shows in the Plugins API while the content scan of that version has no final result. The right response is to check the scan again later. Do not upload the same files a second time. Set a time limit of your own, such as 15 minutes, and contact support if the scan is still `processing` after you have reached that limit several times.